**My terminal sat quiet for several seconds, and the final text didn't match the tutorial's sample. Did I assemble the async loop wrong?**

Both things are normal. The program in Anthropic's "Build an async tool loop" tutorial prints Claude's `text` blocks. In a typical run with `claude-opus-5-6`, the model that the Python code requests, Claude calls `run_tests`, waits for the result, and reports the failed test. The pause comes from the stand-in tool, which sleeps for 10 seconds.

Claude may wait by calling the `wait` tool or by ending its turn, perhaps after saying that the tests are running, and the loop handles either path. The report's wording differs from run to run. The tutorial's sample mentions 227 passing tests and one failure, `test_login`.